Running a private signer sounds like extra work to the two-person infrastructure team at a podcast network. To let Claude use their episode-publishing tools, they download the root of a well-known authority that browsers already trust and try to add it. It is turned away.

The rejection is expected. For an MCP tunnel in Claude Enterprise, the certificate authority (CA) has to be a private, self-signed root, and a publicly trusted root fails that type requirement, so Anthropic refuses it. The other kind of CA that misses the requirement behaves differently: an intermediate CA uploads without an error, and then each request fails when the tunnel has no other CA.

The team should create its own root, self-signed and dedicated to the tunnel, using ECDSA P-384 as the key for the new CA.